A developer at an online tutoring company has to schedule thousands of Zoom sessions each morning, and her current script loses track whenever a call fails or a notification never arrives. She wants a design that holds up at that volume.

The partner-built Zoom plugin in the GitHub repository anthropics/knowledge-work-plugins has a reference file for this case: `skills/general/references/distributed-meeting-fallback-architecture.md`, under `partner-built/zoom-plugin/`. Its title is "Distributed Meeting Creation and Event Processing with Fallbacks", and it recommends its architecture for high-volume meeting creation with resilient event processing. The file gives core design considerations, a reference topology, and TypeScript examples for creating meetings and for receiving and processing webhooks. The plugin as a whole is a Claude plugin for planning, building and debugging Zoom integrations.